**Can a telemetry destination get switched off without us doing it?**

*Spans from the Claude API stopped arriving at our collector. Nobody on the team changed the destination, so I figured it must still be enabled. Am I wrong to assume that?*

Don't assume it, because the Claude API can disable a telemetry destination itself. Check by retrieving the destination with `GET /v1/organizations/telemetry_destinations/{destination_id}` (a beta organization endpoint) and looking at its `state` field. An enabled destination shows:

```json
"state": {
  "type": "enabled"
}
```

This matters because a workspace's OpenTelemetry spans go to the enabled destinations that cover it. The same response includes the most recent delivery results under `delivery_health`. Anthropic's OpenTelemetry export guide explains how spans are delivered and when the API disables a destination.